Anyone on the internet can post a review of a campsite-booking site's pitches. An agent reads those reviews, and to save clicks the developer let it edit listing records with no approval step.

That pairing breaks a rule for securing Claude Managed Agents (beta): no agent that reads untrusted input should have a tool on the `always_allow` permission policy that writes files, runs commands, or changes records. Public reviews are untrusted input, and editing a listing changes a record.

The developer should review which tools and credentials the agent holds while it reads reviews. If it does not need the editing tool, leave that tool disabled. If it does, move the tool's `permission_policy` off `always_allow`. The value `always_ask` is recommended when a tool's changes outside the sandbox cannot be undone.